**Q: Thinking of going down to the Free plan. What happens to my Claude profile and the artifacts on it?**

You keep your username, but the profile becomes much more limited. On the Free plan, the artifacts you added don't show on your Claude profile, their public links may stop working, and you can't add or update any.

You can still remove your name, bio, links, or collections, but you can't add or change them. You can also make the profile private. Think before you do, because making it public again requires a Pro, Max, or Ultra plan. Claude profiles and usernames are in beta on Ultra plans.